**`organization_url_fetch_disabled` and the projects analytics list**

`organization_url_fetch_disabled` is an error code that the Anthropic Python SDK added in version 2.17.0, dated 2026-12-03. It was one of two API features in that release. The other was an analytics list of projects in the new projects experience, which was introduced as a beta. The remaining changes in 2.17.0 were performance improvements to streaming, structured outputs and tools.